The `--transform` flag of the `ant` CLI, combined with `--format raw` and `--raw-output` on a list command, picks out a Claude Managed Agents resource's ID by its name. The expression has the form `data.#(name=="<name>").id`. On the self-hosted Docker Compose stack, it finds the agent `Quickstart agent` and the stack's environment, which is named `compose-sandbox`:

```bash
AGENT_ID=$(ant beta:agents list --format raw \
  --transform 'data.#(name=="Quickstart agent").id' --raw-output)
ENVIRONMENT_ID=$(ant beta:environments list --format raw \
  --transform 'data.#(name=="compose-sandbox").id' --raw-output)
```